**When I filter the hillclimb report by tag or by split, are the percentages stale? I've been burned by dashboards where the header number came from some precomputed summary.**

They stay current. The hillclimb eval report, `report.html`, computes every aggregate in its UI from `examples[].results` at render time. In the hillclimb state schema (v2), `examples` lists every row in the eval set, and each row's `results` maps a variant id to that variant's per-repetition results. Since the aggregates come from those rows, the `% (n/N)` on screen always matches the rows that are listed. The match also holds under filters: narrow the view to the `test` split or to one tag, and the figure reflects the rows that remain.